**Q: One sample size calculation for the primary endpoint satisfies the template in Anthropic's clinical-trial-protocol skill, doesn't it?**

No, Section 9.2 of `FDA-Clinical-Protocol-Template.md` in anthropics/healthcare asks for more than a single calculation. Investigators are told to present calculations from a suitable range of assumptions in order to gauge how robust the proposed sample size is. They should also discuss whether that sample size provides sufficient power for addressing secondary endpoints or exploratory analyses. The template's examples of exploratory analyses are subgroup analyses and moderator analyses involving an interaction term, and it refers readers to Section 9.4.9, Exploratory Analyses.